How long should the key last, who should it act as, and in which workspace should it work? The Claude Console asks for these three decisions, plus a name, whenever you create a Developer API key for the Claude API. Lifetime goes in the setting labeled **Expires**, identity is picked under **Linked account**, and the workspace is picked under **Scope**.